Claude Fable 5, working in Claude Cowork (Anthropic's agentic AI system for knowledge work), uses shared context in two ways during a long task, according to Anthropic. When a question or decision point comes up, it looks for the answer in what the user shared. It also checks its own work against that context as it goes. Anthropic therefore suggests supplying something concrete to judge against, such as an early draft of a report together with the final version; Claude works out the user's standards from what changed between them.